`import anthropic, httpx2` is the core of a one-line check for an environment where the `anthropic` Python SDK 1.x has been installed. `httpx2` is the maintained fork of `httpx` that 1.x uses as its HTTP layer. If the command prints a version number, both packages imported, and the number identifies the SDK release present. The check applies only once 1.x is in the environment.

```bash
python -c "import anthropic, httpx2; print(anthropic.__version__)"
```